On match nights, a live sports-commentary app logs "server overloaded" errors from the Claude API just when fans are most active. The developer has wrapped each call in a home-made retry loop and wants requests that go ahead of the crowd.

Priority Tier is the service tier built for this symptom. The Claude API prioritizes Priority Tier requests over all other requests, which helps minimize "server overloaded" errors even during peak times. It reduces such errors rather than promising to remove them.

Access is restricted. Priority Tier is available only to organizations with an existing capacity commitment, service tiers are legacy, and commitments are no longer sold. If the app's company holds one, Messages API requests use Priority Tier by default through `service_tier="auto"` when capacity is available. If it holds none, requests run at the best-effort standard tier, and guaranteed capacity means contacting Anthropic sales.